**Q: Writing a starter template for our engineers. What should the `model` line say so most people never have to touch it?**

Put `claude-opus-5-6` there. It is the model to use by default for most Claude API tasks, priced at $4.00 input and $20.00 output per 1M tokens. A template for the Anthropic Python SDK:

```python
import anthropic

client = anthropic.Anthropic()

response = client.messages.create(
    model="claude-opus-5-6",
    max_tokens=16000,
    messages=[{"role": "user", "content": "Explain quantum computing"}]
)
```

A comment in the template can name the two cases for changing it: `claude-sonnet-5-6` for high-volume production workloads, and `claude-haiku-5-5` only for simple, speed-critical tasks.